# Two Voices in One SKILL.md: Description and Body Compared

A Claude Code plugin skill is defined by a `SKILL.md` file with two parts: YAML frontmatter, which includes a `description`, and a Markdown body of instructions. The skill-development skill in Anthropic's plugin-dev plugin sets a different grammatical rule for each part.

| Part | Required form |
|---|---|
| Frontmatter description | Third person |
| Body instructions | Imperative/infinitive, verb-first, not second person |

**The description.** The correct pattern reads:

```yaml
description: This skill should be used when the user asks to "create X", "configure Y"...
```

These two are marked incorrect:

```yaml
description: Use this skill when you want to create X...
description: Load this skill when user asks...
```

**The body.** Correct instructions look like this:

```
To create a hook, define the event type.
Configure the MCP server with authentication.
Validate settings before use.
```

Their second-person counterparts are incorrect:

```
You should create a hook by defining the event type.
You need to configure the MCP server.
You must validate settings before use.
```

**Later revisions.** Both parts reappear among the common improvements that the skill-development skill lists for iterating on a skill. Strengthening trigger phrases, the phrases users would say that should trigger the skill, is a change to the description. The other four are moving long sections from `SKILL.md` to `references/`, adding missing examples or scripts, clarifying ambiguous instructions, and adding edge case handling.